**I symlinked CLAUDE.md to AGENTS.md and committed it. I assumed Git handles that the same everywhere, but my Windows teammate's CLAUDE.md has just one line in it. What happened?**

Git checked your committed symlink out as a plain text file, which it does on Windows unless `core.symlinks` is enabled. That clone now has a one-line `CLAUDE.md` where Claude Code should find your instructions. Recreating the link by hand has a hurdle too, since creating a symlink on Windows needs Administrator privileges or Developer Mode.

Replace the symlink with a regular `CLAUDE.md`, next to `AGENTS.md`, that imports the shared file:

```markdown
@AGENTS.md
```

Choose the import over the symlink whenever you or anyone who clones the repository works on Windows.